Server-side fallback is unavailable for Claude Haiku 5.5, so a request that tries to set it up through a `fallbacks` list gets a 400. The computer tool is another source of 400s for this model. On Google Cloud and on the Claude API, Claude Haiku 5.5 takes `computer_toolset_20260801` and refuses this entry:

```json
{"tools": [{"type": "computer_20250124"}]}
```

Declare `{"type": "computer_toolset_20260801"}` in its place on those two platforms, and leave `fallbacks` out.